A startup founder has just added a travel plugin to Claude and is unsure how to word her first request. The Claude marketplace listing for Otto Travel shows how with four examples under "Try asking", all in ordinary language and all mentioning Otto by name:

- "Ask Otto to book me SFO to JFK Tuesday morning, aisle seat, under $600"
- "Otto, extend my Chicago hotel one more night"
- "Have Otto move my Thursday flight to Friday"
- "Otto, get me a midsize rental car at O'Hare Tuesday through Thursday"

The first combines a route, a time, a seat preference and a price cap in one sentence. The second and third change existing plans, and the fourth requests a car by size, place and days. The founder can follow the same pattern with her own cities and dates.